Twenty minutes after starting a data export through an MCP server, Kwame's app has heard nothing, and he cannot tell whether the job was dropped. If the request was wrapped in a task, a durable record of its execution state, the Model Context Protocol proposal SEP-1686 (created 2025-10-20) lets him ask directly with `tasks/get`, passing `taskId` in `params`.

```json
{
  "jsonrpc": "2.0",
  "id": 3,
  "method": "tasks/get",
  "params": {
    "taskId": "786512e2-9e0d-44bd-8f29-789f320fe840",
    "_meta": {
      "modelcontextprotocol.io/related-task": {
        "taskId": "786512e2-9e0d-44bd-8f29-789f320fe840"
      }
    }
  }
}
```

The proposal's example response echoes the `taskId` and reports `"keepAlive": 30000`, `"pollFrequency": 5000` and `"status": "submitted"`. Kwame reads `status` to see where the job stands. SEP-1686 describes the experimental tasks feature of the `2025-11-25` specification and does not reflect protocol changes made after it was finalized.